**Click members of the browser use tool**

`left_click`, `right_click`, `middle_click`, `double_click` and `triple_click` are the click members of `browser_toolset_20260801`, the Claude API's browser use toolset that your application runs in its own browser. All five share one input shape. `target` is a `Target`, meaning either a coordinate or a referenced element. The optional `modifiers` is a key chord held during the click, such as `"shift"` or `"ctrl+shift"`, and the optional `tab_id` selects the tab. `double_click` and `triple_click` use the left button, and `triple_click` typically selects a line or paragraph.